**Python behind a gateway that expects `X-Api-Key`**

A gateway that looks for the Claude API key in `X-Api-Key` won't find it there once you run version 2.0.0 of the Python `anthropic` package, which uses a bearer token. To restore the header, write a function that checks whether `Authorization` holds your key, deletes it, sets `X-Api-Key`, and returns the request. Hand it to the HTTP client's `auth` argument, where it also applies to retries. The async form appears below; the synchronous `Anthropic` client uses `DefaultHttpxClient`.

```python
import httpx2
from anthropic import AsyncAnthropic, DefaultAsyncHttpxClient


def send_x_api_key(request: httpx2.Request) -> httpx2.Request:
    if request.headers.get("Authorization") == f"Bearer {api_key}":
        del request.headers["Authorization"]
        request.headers["X-Api-Key"] = api_key
    return request


client = AsyncAnthropic(
    api_key=api_key, http_client=DefaultAsyncHttpxClient(auth=send_x_api_key)
)
```